**Counting unfinished batches across many pages**

How many Claude Message Batches in a Workspace have not yet ended? Answering that means looking at all of them, and the API delivers its list in pages. Python code does not have to request each page by hand, because the Anthropic SDK fetches the next one as the loop proceeds. Passing `limit=20` does not stop the loop at twenty batches. The call that gives this behavior is `client.messages.batches.list`:

```python
import anthropic

client = anthropic.Anthropic()

unfinished = 0
for message_batch in client.messages.batches.list(limit=20):
    if message_batch.processing_status != "ended":
        unfinished += 1
print(unfinished)
```